After your C# code has run a custom tool for an agent in Claude Managed Agents (beta), the output has to go back to the session tied to the right call. Three things are sent: the call's ID, a text block with the output (or the placeholder "(no output)" if the string is null or empty), and an error flag. They are the `CustomToolUseID`, `Content` and `IsError` properties of `BetaManagedAgentsUserCustomToolResultEventParams`:

```csharp
var result = new BetaManagedAgentsUserCustomToolResultEventParams
{
    CustomToolUseID = call.ID,
    Content = [new BetaManagedAgentsTextBlock { Text = string.IsNullOrEmpty(text) ? "(no output)" : text }],
    IsError = false,
};
await client.Beta.Sessions.Events.Send(session.ID, new() { Events = [result] });
```